Which endpoint do the Messages API's two eligibility statuses refer to? Claude's Messages API, used for direct model prompting, is eligible for HIPAA readiness. It is eligible for zero data retention (ZDR) as well, subject to restrictions on the group of models called Covered Models. One applicable endpoint is named for both of these statuses, and it is `/v1/messages`.